**Q: How do I describe the fields I want the clinical-note-extract skill to pull out?**

Each field in the schema has the shape `{desc, finding?, check?}`, with the last two optional. `desc` says what to look for, phrased in the note's own terms. Setting `finding: true` means the assertion gets classified, which covers presence, temporality and experiencer. `check` tells the validation step how to test the value, and its form is open-ended:

```
{kind: "terminology"|"range"|"date"|"pattern"|"enum"|..., ...params}
```

In practice Claude builds the schema from your request. The skill, from the healthcare plugin in anthropics/healthcare, tells Claude to read `references/01-define-schema.md` for this step and to confirm the schema with you before extracting anything.